So that promotional seats go to active researchers, Anthropic reserves the option of moving an idle research group back to standard Team pricing. The threshold is 90 days without activity, and the wording is "may", so the move is possible rather than certain. Anthropic says that it will send the admin an email first. This condition is part of the Claude Team plan for scientists.